Enterprise Admin Console management of Claude Code in the terminal and in VS Code has three requirements on the organization's side. The administrator must be an Owner or Primary Owner. The developers must be members of the organization, just as its Claude Desktop users are. The **Connection** page under **Organization settings > Desktop 3P** must be saved, and its provider can't be Claude Platform on AWS or Claude Models on Google Cloud (Anthropic managed). Separate requirements cover Claude Code versions and network access on developers' computers.